Helping enterprises move AI out of the pilot stage and into production is the work of a 30-person professional services company in North America that uses Claude for its own operations first and deploys for clients only after that. The company is Blank Metal, which dates from 2025. Anthropic's customer Q&A describes it as an AI-native engineering firm and classes its company size as small.